A months-old grouping rule now matches only a handful of entries, and a fund administrator wonders whether it has stopped earning its place.

The tres-rollup-review skill in the TRES Finance plugin for Claude Code says a low count does not make an existing rollup rule useless. In Mode B, the standalone review, an Active or Pending rule may already have rolled up its pool, and those rollups are excluded from Check 1, the exact-impact count. A working rule shows only the few recent un-rolled sub-transactions. So Claude also counts what the rule produced:

```graphql
subTransaction(type_In: ["rollup","rollup_fee"], typeId: "<rule_id>") { totalCount }
```

The skill has Claude report both numbers, in the form "currently matches N new sub-txs; has already produced M rollups".